Having HIPAA enabled is the one stated condition that excludes an organization from the general availability of per-group configuration for Claude Code. For other organizations on Enterprise plans, the ability to assign separate server-managed settings to each group of members is generally available. The feature in question is group-based Claude Code settings.